The SurveyMonkey plugin for Claude provides seven tools for looking up surveys and what they contain. Surveys are covered by `search_surveys` and `get_survey`, pages by `get_page` and `get_pages`, and questions by `get_question`, `get_questions` and `get_question_types`. Apart from these lookup tools, the plugin's Claude marketplace listing also names a tool called `get_server_info`.